**Q: Our style guide favors named constants over string literals. Anything to verify before I reference an `anthropic.ModelClaude...` constant for a current model?**

Yes: read the release notes of the Claude API Go SDK first and confirm that the constant is present in the release you build against. The typed `anthropic.ModelClaude*` constants lag model launches, so the one for a current model may not be in that release at all. Some releases carry constants only for previous-generation models.

If the constant is missing, the model is still reachable. `anthropic.Model` is an alias for `string`, and a plain id like `"claude-opus-5-6"` for Claude Opus 5.6 is accepted in the `Model` field on any SDK version.